Priya keeps the books for a chain of three bakeries, and her figures live in spreadsheets. She has no accounting system hooked up to her assistant and wonders whether she can still get an entry drafted.

She can. The journal-entry skill in Anthropic's finance plugin covers both cases. When an ERP or data warehouse is connected, it tells Claude to pull the period's trial balance, subledger detail for the relevant accounts and prior period entries of the same type, and to identify the current general ledger (GL) balances for the affected accounts. With no data source connected, the skill has Claude suggest connecting one, pasting trial balance data or uploading a spreadsheet. Claude is then to ask for the trial balance or GL balances, subledger detail or supporting schedules, and, optionally, prior period entries. Priya can upload her spreadsheet and leave out last month's entry if she lacks it.